**We have an internal git mirror and I'd love our self-hosted Claude Code sessions to clone from it. Where does that go, and does it only run the first time?**

Write a `checkout` lifecycle hook, an executable in the directory set by `--hooks-dir`. It takes the place of the runner's built-in clone and fetch.

It runs more than once: the runner invokes it for each repository, each time it starts a session, and that includes when the session resumes or is requeued. Write the script with those repeat runs in mind.

Cloning from a read-through mirror reached over HTTPS or SSH is one of its intended uses. The hook also suits seeding a working tree from an archive or applying per-session git auth. Claude Code self-hosted environments are in public beta on Team and Enterprise plans.